Four qualities separate a great CLAUDE.md project context file for Claude Code from a weak one: text that is concise and easy for a person to read, commands that can be copied, pasted and acted on, patterns specific to the project in place of generic advice, and notes on gotchas and warnings that are not obvious. These are the key principles listed under "What Makes a Great CLAUDE.md" in the claude-md-improver skill, found in the CLAUDE.md Management plugin of Anthropic's claude-plugins-official repository.